**A teammate's notes for Claude Managed Agents say to call `client.agents.create` in TypeScript. Is that the right path, and what do I install first?**

The path is missing a level. In the Anthropic TypeScript SDK, the Managed Agents methods sit under `client.beta`, so the call is `client.beta.agents.create`. Environments and sessions follow the same pattern: `client.beta.environments.create` and `client.beta.sessions.create`.

Install the SDK from npm:

```bash
npm install @anthropic-ai/sdk
```

Then import its default export and build a client:

```typescript
import Anthropic from "@anthropic-ai/sdk";

const client = new Anthropic();
// client.beta.environments.create(...)
// client.beta.agents.create(...)
// client.beta.sessions.create(...)
```

That one `client` object gives you all three calls.